**Reference: the 24 tools of the Conductor MCP server**

Conductor appears under plugins in the Claude marketplace on claude.com with the tagline "Analyze your brand presence and sentiment in AI". It is an MCP (Model Context Protocol) server that can be added to Claude, and its listing names 24 tools. The listing presents them as a single list of names, so the grouping below is drawn from the names themselves.

**Insights and tracking (5):** `ai_brand_insights`, `ai_citation_insights`, `keyword_insights`, `tracked_configs`, `ai_query_fan_out_insights`

**Pages (3):** `pages_discovery`, `pages_detail`, `pages_trends`

**Content briefs (3):** `create_content_brief`, `get_content_brief_insights`, `update_content_brief_insights`

**Drafts (4):** `generate_draft_content`, `get_draft`, `list_drafts`, `update_draft_content`

**Scoring and comparison pages (2):** `get_content_score`, `update_comparison_pages`

**Suggestions and links (3):** `suggest_title_and_meta_descriptions`, `suggest_internal_links`, `update_draft_internal_links`

**Content profiles (4):** `create_content_profile`, `get_content_profile`, `list_content_profiles`, `update_content_profile`

Several patterns make the names easier to remember. The four content profile tools use the verbs create, get, list and update, and the list tool is the only one of them with a plural ending. The four draft tools use generate, get, list and update. Internal links appear in two names, one starting with `suggest` and one starting with `update_draft`. All three page tools put `pages` first, whereas `update_comparison_pages` puts it last. Counted this way, the first two groups hold eight tools and the remaining five groups hold sixteen.